Rodrigue Schäfer, Vice President of Platform at Delivery Hero, credited models rather than tools for the company's results with agentic engineering. In the Claude customer case study on Delivery Hero, he said: "The tooling itself wasn't the main driver of the success of agentic engineering." He added: "The main driver was the new models that were substantially better in terms of quality." The statement is his own assessment of what happened at Delivery Hero.